**Are there any courses for an admin introducing Claude at a nonprofit? I see two with similar-sounding names and can't tell which I need.**

The two courses do different jobs, and both are key resources for the Foundation phase (technical setup and access) of a Claude for nonprofits rollout. "Driving adoption at your organization" comes with customizable templates for change management, so choose it when you are planning how staff will take up Claude. "Deploying Claude Enterprise with confidence" covers the five decisions that shape a rollout, and it is meant for Enterprise plans. An admin on an Enterprise plan has reason to take both, while the adoption course is the one that supplies change management templates.